Two departments of a school-bus contractor each removed Anthropic's roles from their Amazon S3 buckets, and now both want their route-briefing assistants back on the old storage. One department used Terraform, the other CloudFormation, and they plan to simply rerun their setup.

That plan suits only one of them. With customer-owned storage for Enterprise Frontier Safeguards (EFS, in beta), the way back depends on the tool that managed the IAM roles:

- **Terraform:** a later apply creates the roles again.
- **CloudFormation:** deploying the template a second time doesn't restore Anthropic's access. This department should contact its Anthropic account team before it selects the bucket for a workspace.

Neither department should select its bucket while the roles are missing. On Claude Platform on AWS, or with fixed role names, a save on a **Draining** bucket can succeed although Anthropic can't write there.